**Describing the result or describing the method**

Aiko, a freelance developer working for a nutrition startup, has two drafts of a Claude prompt for athlete meal plans. One lists what the finished plan must contain. The other tells Claude what to work out first, second and third. She wonders which to try.

Claude Academy's Claude with Amazon Bedrock course tested both styles on a one-day meal plan prompt. The process steps approach, which gives Claude an order to follow, told it to calculate calories first, then figure out macros, then plan timing, and so on. It scored 7.3, a significant improvement over the 3.92 of the baseline prompt without guidelines. Quality guidelines, which list qualities the output should have, scored 7.86.

Both styles lifted the score well above the baseline in that test, with guidelines somewhat ahead. Aiko can also combine them, as professional applications often do.